A legal operations manager named Dana is mapping where her team's paperwork lives before rolling out Claude. Memos sit in SharePoint, matter files are in another system, and executed contracts are somewhere else again. She wants to know which of these Claude can read directly.

Connectors, which give Claude access to tools a team already uses, cover several common legal systems:

- **Microsoft 365** reaches agreements and memos stored in SharePoint or OneDrive.
- **iManage** reaches the same kinds of documents when a team files them by matter.
- **Ironclad** holds signed agreements, so Claude can find an NDA already in place with a company.
- **Docusign** covers agreements that the team has sent or signed there.

If Dana's system isn't among these four, the Claude for legal collection lists more connectors, and NetDocuments is one of them.